Build, copy, and list in a single shell line: that pattern makes file delivery checkable in the code execution tool on the Claude API.

```bash
python /tmp/make_report.py && cp /tmp/report.pdf "$OUTPUT_DIR/" && ls "$OUTPUT_DIR"
```

The `ls` step belongs in the same command as the copy, and its output confirms that `report.pdf` was captured. Prompt for it whenever your application needs the file. The tool description instructs Claude to share files through `$OUTPUT_DIR`, but Claude never receives the record of captured files, which is the result's `content` list.